**How campaigns are supported on Android**

Campaign mode is one of the uses that the partner-built Zoom plugin's `contact-center/android` skill covers for native Android apps. When an integration needs campaigns, the Zoom Contact Center SDK for Android provides support through two things, as the skill in anthropics/knowledge-work-plugins describes it: a web campaign service and campaign metadata.